**Check before retiring: will a future session need this store?**

Three lasting changes follow from one call on a Claude Managed Agents memory store (beta): writes stop because the store turns read-only, attachment to new sessions is blocked, and default listings omit the store unless `include_archived` is `true`. None of this can be rolled back, since the API offers no unarchive. A store that upcoming sessions still have to attach should therefore be left as it is. The call in question is archive, written this way in the Python SDK:

```python
client.beta.memory_stores.archive(store.id)
```